A translation-management vendor needs to learn which client companies can get zero data retention (ZDR). Its developer assumes he must upload the client roster to Anthropic, so he begins building an export.

No export is needed. Claude Platform handles this with Anthropic's ZDR eligibility list, a CSV file that he compares with his end customers (the vendor's clients) on his own systems. He doesn't send Anthropic their names for this check. He can write his own tooling or use the matching script from his Anthropic account team.

A parser has little to handle. The file has a header row and two columns, `legal_name` and `domains`. When a company has several domains, semicolons separate them, so he splits that field on `;`. Some companies have no domains, so the code must accept an empty value. He then compares each client's domain and legal name with the list.